# How to change effort now and keep it for later sessions (TypeScript Agent SDK)

**Goal:** a user picks the `xhigh` effort level in your app. The session in progress should switch to it, and future sessions on the same model should start with it. In the TypeScript Agent SDK this takes two calls on the `Query` object, because each call does half of the job.

**Step 1: check the version.** Saving an effort level requires TypeScript SDK v0.3.277 or later, which bundles Claude Code v2.1.277.

**Step 2: save the default.** Call `updateSettings()` with the `"userSettings"` source and the `effortLevel` key, passing the level as a string. The method records it under `modelSettings` in the user settings file as the default effort for the session's current model. Send nothing else in that request: `updateSettings()` writes one allowlisted key per source, `effortLevel` for `"userSettings"` and `outputStyle` for `"localSettings"`. Later sessions see the value when they load that source.

**Step 3: change the live session.** The save leaves the running session at its existing effort level. `applyFlagSettings()`, which changes settings on a running session and is available only in streaming input mode, handles this part:

```typescript
import { query } from "@anthropic-ai/claude-agent-sdk";

// messageStream is your app's async stream of user messages
const q = query({ prompt: messageStream });

await q.applyFlagSettings({ effortLevel: "xhigh" });
```

The new level applies by the next turn.

**Step 4: treat `max` separately.** If the user selects `max`, `updateSettings()` writes nothing to disk, since that level exists only for a session. Don't tell the user that `max` was saved as a default.